**Confirming that organization policy reached a Claude Code device**

An administrator who has delivered managed settings, the organization policy that Claude Code enforces over local configuration, can confirm delivery with help from a developer. The entry to find is `Enterprise managed settings`, which appears among the setting sources listed on the **Status** tab. To open that tab, the developer starts Claude Code in a terminal and enters this command:

```text
/status
```